**Questions and answers: when a Claude Code watch stops making progress**

These answers concern a watch, the work that Claude continues on a pull request after `/ship` or `/steward`.

*The message says `has stalled`. Is Claude still checking my pull request?*
No. Checking has stopped, and the watch ends within an hour if the session remains idle. Should the message include `Fix that first`, resolve the error printed above it. The message also contains the command that restarts the watch, such as `/steward 41`.

*I see `is waiting. Claude's last turn`. What should I do first?*
Read the rest of the message, and do the same for `is still waiting on an error`. Where it reports a failed sign-in or failed access, look up the error above it and fix that before anything else.

*Can I make Claude try again right away?*
After either waiting message, sending Claude a message retries now. The cost is that doing so can lift the watch's limits for that turn.

*What does `gh couldn't say where the pull request's head and base stand` mean?*
Claude tried to push and Claude Code refused that push. The GitHub CLI has its own error, which you can see from your shell:

```shell
gh pr view
```

*Could my GitHub CLI version be responsible for that refusal?*
In Claude Code versions before v2.1.331, a GitHub CLI older than 2.63 is one cause. Run `gh --version` in your shell to find out. After updating the CLI, type `/steward` to start the watch again.